`user_actor` is the actor type that the Claude Code Analytics API assigns to developers who authenticate through OAuth, the most common way users appear in the data. The person is identified by `email_address` inside the record's `actor` field, which names who performed the Claude Code actions:

```json
"actor": {
  "type": "user_actor",
  "email_address": "developer@example.com"
}
```

One actor can have several records for the same day, so add them up to get that developer's daily totals.